**Q: A colleague mentioned something called Vylo in the Claude marketplace. What does it actually do?**

Vylo is a meeting-memory product, and its Claude marketplace listing carries the tagline "Your meeting memory." According to that listing, Vylo records your meetings and turns them into clean notes written in English. It does this across 18+ Indian languages, so a conversation held in one of those languages still ends up as English notes. The marketplace page has an "Add to Claude" button, and once Vylo is connected, you can ask Claude questions about the meetings that Vylo has captured for you.